**Drafting playbooks from 30–90 days of incidents**

A team's pager history, alert-channel threads and postmortems for incidents resolved in the last 30–90 days supply the raw material for its triage playbooks. Claude groups those incidents into failure classes, and each class gets a draft file under `skills/triage/references/*.md`. The same pass yields a seeded `lessons.md` and a proposed routing tree in `ONCALL.md`, which combines CODEOWNERS with the record of who actually responded. Entries with low confidence keep their marking, and no draft skips human review. Anthropic's On-Call Kit (anthropics/oncall-kit) calls this step Phase 1, Mine.